# Claude.ai and Cowork compared: what skill-creator runs in each

The skill-creator skill in the anthropics/claude-plugins-official repository gives Claude separate instructions for Claude.ai and for Cowork. The differences follow from which tools each environment provides.

**Subagents.** Cowork has them, so the main workflow works there: Claude can spawn test cases in parallel, run baselines and grade the results. If severe timeout problems come up, the skill accepts running the test prompts in series. Claude.ai has no subagents.

**Benchmarks and blind comparison.** On Claude.ai, Claude is told to leave out quantitative benchmarking, because the baseline comparisons behind it aren't meaningful without subagents, and to concentrate on qualitative feedback from the user. Blind comparison, in which two outputs are judged A/B, requires subagents and is left out as well.

**Description optimization.** This stage tunes the description field that determines whether Claude invokes a skill, and it requires the `claude` CLI tool, specifically `claude -p`. For that reason the skill says to skip it on Claude.ai. In Cowork the skill expects `run_loop.py` and `run_eval.py` to work, because they call `claude -p` via subprocess and use no browser. A timing condition applies there: Claude holds the stage back until the skill is fully finished and the user agrees that it's in good shape.

**Packaging.** Here the two environments match. The `package_skill.py` script needs only Python and a filesystem, so it runs in Cowork and on Claude.ai alike, and a Claude.ai user can download the `.skill` file that it produces.